**`PerformMessageOfChannel`, `listChannelPinnedMessages` and `getForwardedMessage`**

These are three operation IDs in the Chat Messages tag (operation group) of the Zoom Team Chat API. `PerformMessageOfChannel` performs operations on a channel message, `listChannelPinnedMessages` lists a channel's pinned history messages, and `getForwardedMessage` gets a forwarded message. The Zoom plugin in anthropics/knowledge-work-plugins maps them to these methods and paths in its `team-chat.md` reference:

```
PATCH /chat/channel/message/events         PerformMessageOfChannel
GET   /chat/channels/{channelId}/pinned    listChannelPinnedMessages
GET   /chat/forwarded_message/{forwardId}  getForwardedMessage
```